IDC Quanta, the Claude connector for IDC's research library, has 12 tools under the `techleader` prefix, covering markets, products and vendors:

```
techleader_get_market
techleader_get_market_requirements
techleader_get_market_vendor_details
techleader_get_market_vendor_ratings
techleader_get_product
techleader_get_vendor
techleader_get_vendor_info
techleader_get_vst_data
techleader_list_market_categories
techleader_list_markets
techleader_list_products
techleader_list_vendors
```

Eight of the names begin with `techleader_get_` and four begin with `techleader_list_`. This group accounts for half of the 24 tools shown on the connector's Claude marketplace listing.